The administrator at a bicycle-repair chain added a trace destination in the Claude Console, and model activity now shows up in the monitoring dashboard. Still, the booking assistant's slowest step is missing. That step is a function in the company's own code that checks workshop availability, and the tool runner executes it. Uploads of parts catalogs are absent too.

What the administrator enabled is OpenTelemetry API tracing, and on its own it does not capture this work. Client tools run by the tool runner, tools in a self-hosted sandbox, and other requests from the SDK, such as uploading files, are captured by SDK tracing. The developer adds it in code by installing the Anthropic SDK and registering a tracer provider, which takes no special permission. With both kinds running, the availability check and the API's spans for a request appear in one trace.